Given a stored profile ID such as `uprof_01HV9Z` and a client ID such as `clid_01ABcDeFgHiJkLmNoPqRsTuV`, a server can ask Anthropic whether that customer is linked to that app. This applies to linked billing in the Claude Platform OAuth beta. The request needs a bearer token for the operator service account, the version header `2026-10-21` and the beta header `user-profiles-search-2026-08-30`. Plain HTTP is used, since the client ID travels in a query parameter that the SDK leaves out, `oauth_app_id`. The endpoint is `GET /v1/user_profiles/{id}`:

```bash
curl "https://api.anthropic.com/v1/user_profiles/uprof_01HV9Z?oauth_app_id=clid_01ABcDeFgHiJkLmNoPqRsTuV" \
  -H "authorization: Bearer $ANTHROPIC_AUTH_TOKEN" \
  -H "anthropic-version: 2026-10-21" \
  -H "anthropic-beta: user-profiles-search-2026-08-30"
```